Aisha, a technical writer who has picked up maintenance of a plugin, wants a repeatable routine for checking her edits to the scripts Claude Code runs on events such as a tool call or a session start.

These scripts are hooks, and the plugin-dev hook-development skill gives a five-step procedure for testing changes to them. It exists because hooks load only when a session starts, so edits don't reach a session that is already running.

First, edit the hook configuration or scripts. Second, exit the Claude Code session. Third, restart with `claude` or `cc`. Fourth, the new hook configuration loads. Fifth, test the hooks in debug mode:

```bash
claude --debug
```

Aisha repeats this edit, exit, restart and test cycle for each change she wants to verify.